**The UUID I'm sending in `organization_id` is copied straight from claude.ai settings, yet listing plugins gives `404`. What should I check?**

A malformed value would have produced `400`, so the format is fine. On a Claude Enterprise Plugins API read that names an organization, `404` has these causes:

1. The organization is not under the parent organization your key belongs to.
2. The Plugins API is not available to that organization.
3. Your key can't read linked organizations and you named one other than its own. `read:plugins` keys are in this group; cross-organization reads need a `read:org_audit` or `read:compliance_org_data` key created for all linked organizations.

One more case to rule out: a key with no organization of its own gets `404` on every request while the Compliance API is off.